**Q: Suppose a colleague asks, months later, how I made a figure in Claude Science. What record will I have?**

Claude Science treats figures, tables, reports and notebooks as first-class objects, and each one ships with four layers of history. The first is a human-readable description of what was done. The second is the exact reproducible code that produced the artifact. The third is the conversation itself, together with the reasoning that led to the result. The fourth is a snapshot of every package and version used.

Anthropic calls this full provenance on every artifact. For your figure, it means you have the explanation, the code, the discussion and the package versions.